**I want custom logging around each tool call, so I'm skipping the runner. In Go, which parts get set up once and which happen on every pass?**

With the Claude Go SDK (`github.com/anthropics/anthropic-sdk-go/v2`), you create the client and the opening history once. `anthropic.NewClient()` gives you the client, and the history begins with a user message containing a text block. Inside a `for` loop, each iteration calls `client.Messages.New` with the model, the token limit, the current history and the tools. Here `tools` is your `[]anthropic.ToolUnionParam`.

```go
client := anthropic.NewClient()
messages := []anthropic.MessageParam{
    anthropic.NewUserMessage(anthropic.NewTextBlock("What is 8 + 13?")),
}
for {
    resp, err := client.Messages.New(context.Background(), anthropic.MessageNewParams{
        Model:     "claude-opus-5-6",
        MaxTokens: 16000,
        Messages:  messages,
        Tools:     tools,
    })
    if err != nil {
        log.Fatal(err)
    }
    messages = append(messages, resp.ToParam())
    // check resp.StopReason, run tools, append results or break
}
```